The 5 MB per-image limit for Claude vision (image input) caps each picture in a Messages API request on Amazon Bedrock and on Amazon Bedrock (bedrock-runtime). The measurement applies to the base64-encoded data, so the encoded form is the one to check. Two further conditions accompany the cap on both platforms: base64 is the only image source type accepted, and the total request size is lower. All Claude models on these platforms support vision under these terms.